Support agents at a satellite-internet provider read Claude Mythos 5.2's troubleshooting notes on a narrow side panel, and the notes run too long. The developer lowers the model's token-spending setting twice and sees roughly the same wall of text.

The setting being lowered is the effort parameter. On Claude Mythos 5.2 and Claude Fable 5.2 it is the main control for thinking depth, latency and cost, but it barely changes how long the replies are. Reply length and tone are changed through the prompt.

So the fix belongs in the instructions, for example: "Give the likely cause in one sentence, then at most four steps, in a calm and direct voice." The value of `output_config.effort` on the Messages API request can then be chosen on separate grounds, namely how much thinking the troubleshooting needs.